**Q: How do I shrink the amount of admin console configuration Claude Desktop stores on each machine?**

In the Enterprise Admin Console, open **Organization settings**, go to the **Telemetry & updates** page under **Desktop 3P**, and turn on **Keep only your organization ID and restrictions on disk**. The configuration copy that each device saves between launches then contains just your organization ID and restrictions.

Check versions first: Claude Desktop releases before 2.7032.0 ignore the switch and keep the whole configuration except secrets. The switch also has side effects. From the first launch after a device trims its copy, the app sends Anthropic no crash reports, and the sign-in screen can't show your organization's name until the configuration downloads.